**Preparing a shell that already has an API key**

A terminal used for other Claude API work may have `ANTHROPIC_API_KEY` exported. That variable gets in the way of scripting Enterprise Frontier Safeguards (EFS, in beta) customer-owned storage, since the Anthropic SDKs choose the API key whenever a key and a token are both set. Remove it with `unset ANTHROPIC_API_KEY`, then place the proper credential in `ANTHROPIC_AUTH_TOKEN`. For these Admin API requests, the proper credential comes from an account with the admin role and is an access token carrying the `org:admin` scope.